**`computer_toolset_20260801` and `computer_20251124`**

`computer_toolset_20260801` and `computer_20251124` are the two replacements for `computer_20250124` when you use computer use with Claude Haiku 5.5, launched on October 7, 2026. On that model, `computer_20250124` fails with a 400 error. The platform decides which replacement applies:

| Platform | Use with Claude Haiku 5.5 |
|---|---|
| Claude API | `computer_toolset_20260801` toolset |
| Google Cloud | `computer_toolset_20260801` toolset |
| Amazon Bedrock | `computer_20251124` |